The `comments` skill belongs to the regulatory-legal plugin, also titled Regulatory Counsel, in Anthropic's claude-for-legal GitHub repository. It reviews open comment periods on NPRMs (notices of proposed rulemaking), logs the decisions made about them and tracks their deadlines. The intended moment to use it is when an NPRM has a comment window open. The command takes one optional argument, `--decide CMT-ID`, which identifies the tracked item whose decision is being recorded.

```
/regulatory-legal:comments
/regulatory-legal:comments --decide CMT-001
```